**We're an Enterprise customer and enabled live sharing in Claude Data back during the beta. I heard it's off by default on Enterprise now that it's generally available, so I assume ours got switched off and we have to enable it again?**

You don't need to enable it again. Live sharing does stay off by default on Enterprise plans, but organizations that turned it on during the beta keep it on. Live sharing is the feature that lets people in your organization who open a shared dashboard see results from the sharer's connections without having access to the data source. Admins can turn it on or off in Organization settings > Artifacts.